Suppose a Python script needs Claude Haiku 4.5 to reason through a scheduling puzzle and must keep the reasoning apart from the reply. Blocks of type `"thinking"` in `response.content` hold the reasoning in `block.thinking`, and blocks of type `"text"` hold the reply in `block.text`.

```python
import anthropic

client = anthropic.Anthropic()
prompt = "A 95-minute meeting starts at 14:40. When does it end?"

response = client.messages.create(
    model="claude-haiku-4-5",
    max_tokens=16000,
    thinking={"type": "enabled", "budget_tokens": 10000},
    messages=[{"role": "user", "content": prompt}],
)

for block in response.content:
    if block.type == "thinking":
        print("Reasoning:", block.thinking)
    elif block.type == "text":
        print("Reply:", block.text)
```

The `thinking` argument here enables extended thinking, a deprecated Messages API mode unavailable on Claude 4.7 and later.